A build engineer wants her Claude Code sessions stricter than company policy demands, with tighter sandboxing and denials in place of prompts. The organization's managed settings choose the looser value each time.

Four keys let her override them, provided she sets them in `~/.claude/settings.json` or passes them with `--settings`:

```json
{
  "permissions": { "denyInsteadOfPrompting": true },
  "sandbox": {
    "network": { "strictAllowlist": true },
    "filesystem": { "disabled": false }
  },
  "autoMode": { "classifyAllShell": true }
}
```

For `permissions.denyInsteadOfPrompting` (v2.1.319 or later), `sandbox.network.strictAllowlist` and `autoMode.classifyAllShell`, her `true` beats a managed `false`. The fourth runs the other way: for `sandbox.filesystem.disabled` (v2.1.359 or later), her `false` beats a managed `true`. The exception covers only those two sources, so project and local files aren't the place for these values.